For a first evaluation of Claude Fable 5, choose work you would not have trusted to an earlier model, such as an ambiguous redesign that would take a person days. Let Claude Fable 5 define the scope, put its clarifying questions to you, and execute the task. Teams seeing the best outcomes apply the model to their hardest unsolved problems. The recommendation is summed up as starting at the top of your difficulty range.